To shrink a running chat from Python, pass the history to Claude with a generous token limit, since thinking and the summary both count against it. Then check why the response stopped.

```python
import anthropic

client = anthropic.Anthropic()
history = [
    {"role": "user", "content": "Name the entities for my recipe app."},
    {"role": "assistant", "content": "Start with Recipe, Ingredient, and Step."},
    {"role": "user", "content": "Now suggest field names for Recipe."},
]

response = client.beta.messages.create(
    model="claude-opus-5-6",
    messages=history,
    compaction={"type": "summarize"},
    betas=["compact-2026-09-04"],
    max_tokens=16000,
)
print(response.stop_reason)
```

The call goes through `client.beta.messages.create` in the Anthropic Python SDK, and the `compaction` and `betas` arguments make it an on-demand compaction request, a Claude API beta.